**A frontend `504` that hides a successful Zoom Scribe transcription**

A browser can report `504` for a Zoom Scribe request that the backend later logs as `200`. The Zoom plugin's Scribe runbook reads this as a browser/edge timeout race, not a failed transcription, and advises polling by request ID. To avoid losing good results this way when fast mode, Scribe's one-short-file mode, sits behind a hosted browser UI, the runbook recommends three steps: a single upload from the browser, a `202` reply from the backend carrying a request ID, and polling from the frontend for completion. It calls this arrangement an async wrapper.